**Anthropic git proxy: credential scope**

The Anthropic git proxy, which serves git for sessions on Claude Code self-hosted runners (public beta, Team and Enterprise plans), supplies credentials only for repositories that are part of the session. Other repositories on the same git host get none. That leaves out a private submodule, a dependency your package manager fetches with git, and a plugin marketplace kept in another repository. Ask people who create sessions to add every needed repository at creation time. Each run of a cloud scheduled task is a session with the task's repositories, so task owners should add every repository their runs need.